# Terraform do's and don'ts at the end of an EFS bucket's life

An infrastructure engineer who retires a Google Cloud bucket used as customer-owned storage for Enterprise Frontier Safeguards (EFS, in beta) has one narrow Terraform job: remove Anthropic's IAM grants and leave everything else standing. It comes after the open Safety Cases have closed, the workspaces are off the bucket, and new objects have stopped arriving.

**Do turn off automated applies.** Any `terraform apply` of the setup file puts Anthropic's grants back.

**Don't separate the setup file from its state.** When the file is missing, Terraform plans to destroy everything that the state still holds, and `prevent_destroy` no longer stops it.

**Do wait for your Anthropic account team.** Even with writes finished, Anthropic needs its access to read stored data and delete expired data. The grants stay until the team confirms that Anthropic has stopped using the bucket.

**Don't disable the key as a shortcut.** Anthropic's access continues, because its accounts can still list and delete.

**Do target the five grant resources**, and pass the values from your last apply in place of these examples:

```bash
terraform destroy \
  -target=google_storage_bucket_iam_member.object \
  -target=google_storage_bucket_iam_member.list \
  -target=google_storage_bucket_iam_member.bucket \
  -target=google_storage_bucket_iam_member.review_object \
  -target=google_storage_bucket_iam_member.review_bucket \
  -var "project_id=acme-claude-storage" \
  -var "project_number=123456789012" \
  -var "organization_id=8a3f2c1e-5b7d-4e9a-a1c6-2f4e8d0b7c35" \
  -var "bucket_name=acme-claude-retention" \
  -var "region=us-east5"
```

**Don't approve a plan that does more.** It must show no additions and no changes, and every resource that it destroys must be a `google_storage_bucket_iam_member`.